Nadia leads a small team setting up browser automation for a retailer's inventory site. She wants to adjust settings for one browser action at a time and asks which types in the Claude Messages API hold such per-action settings.

The API defines config override objects for individual tools in its browser toolset. `BrowserReadPageConfig` holds the config overrides for `read_page`, the tool that returns a page's accessibility tree. `BrowserRightClickConfig` holds them for `right_click`, which right-clicks at a coordinate or on a referenced element. `BrowserScreenshotConfig` holds them for `screenshot`, which captures the current viewport.

Other browser tools follow the same naming, for example `BrowserNavigateConfig` for `navigate` and `BrowserScrollConfig` for `scroll`. These config objects are separate from input types such as `BrowserReadPageInput`, which describe the `input` of a tool call.